Looking at a modelled binder on its target, a structural biologist wonders whether the contact surface is physically reasonable: whether it fits snugly, forms enough hydrogen bonds and avoids too greasy an exterior.

For orientation, the thresholds reference of Anthropic's binder-gauntlet skill gives BindCraft's default interface-physics filters, as reported in the methods of Pacesa et al. 2025:

- shape complementarity > 0.60
- more than 3 interface H-bonds
- fewer than 4 unsatisfied buried polar atoms at the interface
- binder surface hydrophobicity < 35 %

His design has exactly 3 interface H-bonds, which puts it on a boundary. The reference warns about such cases: check whether each inequality includes its boundary value against BindCraft's `default_filters.json` before quoting the filters as exact.